**Q: I built a little notes pane as a Claude Code mod. My delete button saves the list, but the notes are gone when I restart. What order should things happen in?**

A control's callback in a Claude Code mod (a plugin whose code draws in the interface) usually does three things: it changes the data, requests a redraw, and saves.

```javascript
onPress: async () => {
  notes = notes.filter((_, j) => j !== i)
  $.ui.invalidate('ui.render')
  await $.store.set('notes', notes)
},
```

That takes care of drawing and saving, but writing to `$.store`, the mod's key-value store, never loads anything back into your `notes` variable. For the list to reappear in the next local session, read it from `$.store` inside a `session.start` hook.